Dmitri teaches an evening course on automation and has just run a sample expense-review agent for his class. Every one of the twelve receipts came back approved, and a student asks whether that counts as success.

It does not, according to the README of the Gate expense-approver example in Anthropic's Claude Managed Agents cookbooks. The README says a healthy run produces a mix of `approve`, `reject`, and `escalated` decisions, "never all of one lane". The agent uses a custom tool called `decide()` for clear approvals and rejections, and another, `escalate()`, for anything ambiguous.

The expectation follows from the data. The receipts in `inbox/receipts.jsonl` are designed to hit every branch of `policy.yaml`: a handful should auto-approve cleanly, while one travel charge always escalates regardless of amount. Dmitri's check is to look for all three outcomes in the results, since twelve rejections or twelve escalations would fail it too.